Ren's weekly report for a large university always shows exactly 20 Plugin collections, although he knows staff have created many more. The university uses Claude Enterprise, and his script makes a single request with no parameters.

He is seeing only the first page. List Plugin Marketplaces (`GET /v1/organizations/plugin_marketplaces`) in the Plugins API is paginated. The `limit` query parameter sets items per page, defaults to 20 and ranges from 1 to 1000. Each response carries `next_page`, a string or null. When it holds a token, Ren passes that token as the `page` query parameter (maximum length 2048) to get the next page.

```bash
curl 'https://api.anthropic.com/v1/organizations/plugin_marketplaces?limit=1000&page=page_MjAyNi0wOS0xNlQxNDowNTowOVo' \
    -H 'anthropic-version: 2026-10-21' \
    -H "Authorization: Bearer $ANTHROPIC_API_KEY"
```

Only Claude Enterprise organizations can use the Plugins API, and those with HIPAA readiness enabled cannot.